**Which test instructions to skip with the Claude API**

Some instructions in the Auto mode test procedure don't apply to a Claude Desktop on 3P deployment that sends inference directly to the Claude API. With `inferenceProvider` set to `anthropic`, one setting that "Test Auto mode checks on one device" may mention has no effect, so an administrator checking the provider's review of Claude's actions passes over every instruction about it. That setting is **Server-side Auto mode checks**.